**Q: If I submit my plugin to Anthropic's directory, is it available right away? And is that only for claude.ai users?**

Neither assumption holds. A plugin submitted to Anthropic's directory has to pass review first. After it passes, people can add it on claude.ai and in Cowork, and it reaches Claude Code through their account, so Claude Code users get it too.

The same plugin folder installs on claude.ai and in Cowork with a different subset of components than in Claude Code, so check which of your components, such as skills, agents, hooks, and MCP servers, are supported there. The directory is one of three sharing routes for a Claude Code plugin. The other two are sending the directory or a `.zip` directly and listing the plugin in your own marketplace.